Fallback credit, the Claude Platform feature in which a refusal carries a token for a retry on a fallback model, has beta status on every platform that offers it. Those platforms are the Claude API, Amazon Bedrock, Amazon Bedrock (bedrock-runtime), Claude Platform on AWS, Claude Models on Google Cloud (Anthropic managed), Claude Models on Google Cloud (Google managed) and Microsoft Foundry. Amazon Bedrock and the Google managed offering have no workspaces, so the token there is bound to your caller identity.